**Q: Where can I deploy Claude Managed Agents on Amazon Bedrock? I was hoping for N. California or Osaka.**

Neither `us-west-1` (N. California) nor `ap-northeast-3` (Osaka) is on the list, although both serve the Messages API. Claude Managed Agents on Amazon Bedrock has its own regional availability, covering 14 AWS regions:

- **Asia Pacific:** `ap-northeast-1`, `ap-northeast-2`, `ap-south-1`, `ap-southeast-1`, `ap-southeast-2`
- **Canada:** `ca-central-1`
- **Europe:** `eu-central-1`, `eu-north-1`, `eu-west-1`, `eu-west-2`
- **South America:** `sa-east-1`
- **US:** `us-east-1`, `us-east-2`, `us-west-2`

On the US West side, `us-west-2` (Oregon) is available, and in Japan you can use `ap-northeast-1` (Tokyo). Managed Agents also uses its own endpoint, client, and setup, separate from `bedrock-mantle`.